`dcf_skill.id` in the Python example below is the identifier that the Claude API returns for a newly created custom Agent Skill. The SDK's `client.skills.create` receives a directory through `files_from_dir`, and that directory needs a `SKILL.md` file at its top level. Later Messages API requests pass the returned ID as `skill_id` in a `container` entry with `"type": "custom"`.

```python
import anthropic
from anthropic.lib import files_from_dir

client = anthropic.Anthropic()

dcf_skill = client.skills.create(
    files=files_from_dir("/path/to/dcf_skill"),
)
print(dcf_skill.id)
```